Elena administers endpoints at an architecture firm whose developers use Claude Code in the terminal and also run Claude Desktop on the firm's own provider. After she deployed new managed settings, Code sessions started from Claude Desktop stopped getting the sandbox that the app passes to them.

Her settings name the firm's Enterprise Admin Console organization in `allowedAdminConsoleOrgUUIDs`, which requires Claude Code 2.1.336 or later and suits computers that need an API key. On a computer that also runs Claude Desktop on the organization's provider, `parentSettingsBehavior` should be set to `"merge"` beside it:

```json
{
  "allowedAdminConsoleOrgUUIDs": ["xxxxxxxx-xxxx-xxxx-xxxx-xxxxxxxxxxxx"],
  "parentSettingsBehavior": "merge"
}
```

Without it, Claude Code ignores the settings that Claude Desktop passes to its sessions, including the sandbox for Code sessions. Elena also makes sure that `forceLoginOrgUUID` and `forceLoginMethod` are absent from the file.